**Finding PayPal sandbox resources and test accounts in Claude**

Information about the PayPal sandbox is split across two slash commands in the PayPal plugin for Claude. For sandbox test accounts, and for testing tips tied to specific scenarios, the command to run is `/test-accounts`. A developer who instead wants sandbox setup, credentials or developer dashboard resources uses `/sandbox`. Both commands come with the plugin, which is listed in the Claude plugin marketplace on claude.com.